Picture a dataset summarization job that Claude completes on the day it was submitted as a message batch. Must the batch remain for the rest of the 29-day retention period? No: deletion is allowed as soon as processing is done, or at any later point. Only a batch still being processed needs a cancellation beforehand. The Message Batches API endpoint for this is the following:

```
DELETE /v1/messages/batches/{batch_id}
```